**Q: We've worked with audit tooling for years, but I want to confirm one term. In the Claude Platform Compliance API, file downloads count as "resource activities," correct?**

Correct. Anthropic defines resource activities as user-driven actions that create or modify resource data, and its examples include downloading a file along with creating a file and deleting a skill. The category covers actions that may affect data or that allow resources to access sensitive information. It has one explicit exclusion: direct interactions with the model are not resource activities. A user deleting a skill appears in this category, while a user interacting directly with the model does not.